An account manager must give a customer a corrective action report. The internal version mentions scrap costs and names the vendor, and it shows that the same defect happened before. She would like all of that gone.

The `root-cause-capa` skill in Anthropic's Claude for Manufacturing plugin treats those items differently. An internal 8D, the eight-discipline corrective action report, holds cost data, other customers' names, supplier identity and internal process detail, and the customer version must not contain them. The costs and the vendor's name come out.

Claude is instructed to perform that redaction as a reviewable diff, never a silent filter, and the diff is what the quality owner approves. The earlier occurrence stays in the customer pack, because the skill holds that removing a recurrence "is misrepresentation, not redaction."